**Our Linux build servers have SFTP disabled. Does that rule out SSH remote sessions from Claude Desktop?**

No. An SSH remote session, where Claude Desktop runs a remote server and Claude Code on another machine, can start on a Linux or macOS host whose SFTP is turned off or broken. Both ends have conditions, and setup fails if any is missing.

The device needs Claude Desktop 3.1623.0 or later and must connect with the OpenSSH client, because the app's built-in SSH client depends on SFTP. The host needs a POSIX shell with `sh` and the standard Unix tools, a Base64 decoder (`base64` or `openssl`), and a SHA-256 tool (`sha256sum`, `shasum`, or `openssl`). Several features, such as file attachments and previews, are off without SFTP.